**Why is my hillclimb report headlining the second metric I listed?**

*I put `quality` first in `_state.json`, expecting the top entry to always win, but the report for my Claude app leads with `pass`:*

```json
{ "metrics": [
    {"id": "quality", "kind": "judge"},
    {"id": "pass", "kind": "binary", "label": "Pass"}
] }
```

The report is following its rule. When an eval has multiple metrics, the `/claude-api hillclimb` report takes the first metric of kind `binary` as its headline, and in your list that is `pass`. It uses `metrics[0]` only when no metric is binary. Order therefore matters in two ways: it decides among several binary metrics, and it decides the headline when there are none.